**Q: Renewal cycles and walk-away rights in the claude-for-legal M&A diligence schema: what values are allowed?**

Two `classify` columns, each with four fixed options, cover these in the "M&A Diligence — Standard" schema of the corporate-legal plugin's tabular-review skill.

The `auto_renewal` column asks "Does the agreement auto-renew? On what cycle?" and is classified as none, annual, fixed_period or evergreen.

The `termination_for_convenience` column records who can end the agreement without cause. Its prompt is "Can either party terminate without cause? Who?" and its values are none, either_party, target_only and counterparty_only. Here the target is the company whose contracts are under buy-side review, and the counterparty is the other contracting party.

The amount of notice needed to terminate is held in a different column, `termination_notice`, whose type is `duration`.